The solo general counsel of a small private company has just absorbed a competitor, but outside counsel holds the signed agreement and he has only a list of the consents owed. He fears he can't begin tracking until the document arrives.

He can start now. The integration-management skill in the corporate-legal plugin of Anthropic's claude-for-legal repository initializes from whatever exists. Besides the purchase agreement, it accepts any combination of a deal summary or term sheet, an integration to-do list or post-close checklist from outside counsel, an existing workplan or tracker that it imports and continues, a closing checklist, or the Required Consents list alone. With nothing written down, he can describe in plain terms who was acquired, when it closed and what remains open.

The tracker is designed to be built out progressively. Partial inputs give a starter tracker that the attorney fills in as more information arrives.